Three worries sit on the whiteboard of a team that builds greenhouse-monitoring agents. Its tool gateway can't tell the irrigation agent from the reporting agent, nobody has decided where credentials live, and a script in the sandbox needs an API key.

Self-hosted Claude Managed Agents has a mechanism for each worry:

- **Agent identity.** The server signs a short-lived token that names the agent, so an MCP server or gateway can give each agent its own access.
- **Secret manager.** The server keeps vault credentials in AWS Secrets Manager, Google Cloud Secret Manager, HashiCorp Vault, or Azure Key Vault.
- **Environment variable credentials.** The agent's commands can call a service while the sandbox holds only a placeholder. The egress gateway puts the real value into the agent's requests.

Access to self-hosted Claude Managed Agents is requested through the team's Anthropic account team.